A nightly Python job at a medical-office landlord needs one reusable helper: agreement text and a list of details go in, a summary string comes out.

Anthropic's `summarize_document()` example has that shape, shown here with a shortened prompt:

```python
import anthropic

client = anthropic.Anthropic()


def summarize_document(
    text, details_to_extract, model="claude-opus-5-6", max_tokens=16000
):
    details_to_extract_str = "\n".join(details_to_extract)
    prompt = f"""Summarize the following sublease agreement. Focus on these key aspects:

{details_to_extract_str}

Sublease agreement text:
{text}
"""
    response = client.messages.create(
        model=model,
        max_tokens=max_tokens,
        system="You are a legal analyst specializing in real estate law, known for highly accurate and detailed summaries of sublease agreements.",
        messages=[{"role": "user", "content": prompt}],
    )
    return next(block.text for block in response.content if block.type == "text")
```

The defaults are Claude Opus 5.6 and 16,000 for `max_tokens`. The `system` prompt casts Claude as a real estate legal analyst, while one user message carries the instructions and the document. The last line goes through `response.content` and returns the first block whose type is `text`.